**CB Insights in the Claude Plugin Marketplace**

CB Insights is one of the plugins in the Claude marketplace, where its page sits at claude.com/marketplace/plugins/cb-insights. The page carries the tagline "Predictive intelligence on private companies" and an "Add to Claude" link for adding the plugin.

The listing presents the plugin as a way to use Claude as a private markets research agent, meaning an assistant that carries out research on private companies. Four kinds of work are named: sourcing companies, building market maps, drafting investment memos and monitoring competitors. All four, the listing says, are powered by CB Insights' predictive intelligence.

Behind that work is a body of data that the listing describes in six parts. The first is a set of 11M+ company profiles, which it calls double-validated. The second is coverage of recent equity deals, which it characterizes as leading. Proprietary taxonomies, unique scores and hidden signals make up the next three parts, and the last is over 20 years of technology research. These descriptions are the listing's own claims about the product.

The stated purpose of this data is to help a user identify relevant, high-potential companies and analyze them. Read together, the tagline names the subject (private companies), the four tasks describe what Claude does with the plugin, and the six data assets describe what those tasks draw on.